**Our account is old and has never been rejected for rewriting past turns on Claude Fable 5.1. Are we grandfathered in for Claude Fable 5.2?**

Account age gives no exemption there. The history-editing check, which applies when a request alters earlier turns of a conversation, is enforced for every account on Claude Fable 5.2 and on Claude Mythos 5.2. On Claude Fable 5.1, edited history might or might not get a 400, which is why universal enforcement counts as a breaking change.

A second account rule matters if you operate more than one account: thinking blocks from Claude Fable 5.2 work only in the account that produced them or in one linked to it. An unlinked account cannot reuse them.